List Session Thread Events and Stream Session Thread Events read the events of one session thread in the Claude Platform's beta Bedrock API. Each is a `GET` request on the thread's path. The listing operation ends in `/events`, and the streaming operation ends in `/stream`, placed directly after `{thread_id}`.

```
GET /anthropic/v1/sessions/{session_id}/threads/{thread_id}/events
GET /anthropic/v1/sessions/{session_id}/threads/{thread_id}/stream
```